One character changes in certain model IDs when code leaves Claude Models on Google Cloud (Google managed). If the model is earlier than Claude 4.6, find the `@` in front of the snapshot date and write a hyphen there instead.

```text
Before: claude-haiku-4-5@20251001
After:  claude-haiku-4-5-20251001
```

The hyphenated version is the one to use on Claude Models on Google Cloud (Anthropic managed).